# Test plan: URLs and page reads in a TypeScript browser executor

An executor is the application code that performs calls from Claude's browser use tool (`browser_toolset_20260801`, stable). These tests cover a hand-written TypeScript executor. The Claude API does not filter the URLs Claude opens, so only your `navigate` handler can refuse a bad one.

```typescript
function resolveTarget(raw: string): string {
  if (["back", "forward", "reload"].includes(raw)) return raw;
  let parsed: URL;
  try { parsed = new URL(raw); }
  catch { parsed = new URL("https://" + raw); }
  if (!["http:", "https:"].includes(parsed.protocol)) {
    throw new Error("Refused scheme " + parsed.protocol); // becomes an error result
  }
  return parsed.href;
}
```

The function reads the scheme through a URL parser, never through a string prefix.

| Input to `navigate` | Expected outcome |
| --- | --- |
| `"back"`, `"forward"`, `"reload"` | Accepted as history keywords |
| `example.com/pricing` | Treated as `https://example.com/pricing` |
| `javascript:`, `file:`, `data:`, or `chrome:` URL | Error result |
| Host missing from the domain allowlist | Blocked at the network layer |
| Allowed host redirecting to an unlisted host | Caught when the handler re-checks after redirects |
| Loopback, link-local, or private address | Blocked, unless the task needs that range |

The last three rows need the allowlist and address rules in addition to the function above.

**Page-read tests.** Load a fixture containing hidden text, and assert that the read omits it. Reads should come from what the page renders, meaning the accessibility tree or visible text, not raw DOM source.

**Metadata tests.** Serve a page whose title is an instruction. Tab titles and URLs, plus each download's `url`, `path`, and `error`, travel to Claude in a `browser_state` block. Confirm that the executor handles them as untrusted input, like everything else a page supplies.